**One person's access versus the office's seat count**

Three new caseworkers start on Monday, and Owen has two questions. He wants to know whether his organization has room for them, and he needs to move an existing caseworker to a different level of access after looking at how much she uses Claude. Until now he has tracked both in a spreadsheet.

The Claude for Government organization admin portal answers these on separate pages. The **Seats** page shows how many seats of each tier the organization has and how many are currently in use, which covers the capacity question. A seat tier decides which models a member can use and how much.

The **Users** page handles individuals. There, an owner such as Owen finds a user, checks their usage, and changes their role or seat tier.